**How long should I let GKE settle after the cluster upgrade before I continue the self-hosted Claude Managed Agents sandbox migration?**

There's no fixed wait. The move to Agent Sandbox `v1beta1` opens by getting GKE to serve both `v1alpha1` and `v1beta1`: a cluster earlier than 1.36.3-gke.1767000 goes to that version or a later 1.36 version. Proceed as soon as this command returns no error:

```bash
kubectl -n cma get sandboxes.v1beta1.agents.x-k8s.io,sandboxclaims.v1beta1.extensions.agents.x-k8s.io,sandboxtemplates.v1beta1.extensions.agents.x-k8s.io,sandboxwarmpools.v1beta1.extensions.agents.x-k8s.io
```

A `conversion webhook` error in the first few minutes means that you should retry. Before you upgrade, note that GKE can't return to 1.35, which a rollback to release 0.16.0 or earlier needs.